**Onboarding letter: writing tool results for our Claude API library agent**

Welcome to the team. You'll be writing the Python functions behind our agent's tools, and whatever they return becomes input tokens, so here are the habits we ask for.

Start narrow. The standard contrast is `get_policy(claim_id)` against `get_all_policies()`: the first returns one record, and the second dumps everything into context. When a tool must return a list, give it `limit`, `fields` and `date_range` parameters, as in our own loan lookup:

```python
def list_loans(member_id, limit, fields, date_range):
    ...
```

Our catalogue search splits a question into sub-queries. A result laid out as one list per sub-query prints a passage again each time another sub-query matches it. Merge the lists instead, so that each passage appears a single time, tagged with the queries that found it and still carrying the label the model uses to cite it:

```text
[doc-41] (queries: "interlibrary fees", "renewal limits")
Loans from partner branches renew once...
```

Please don't shorten a repeat to "already shown above". Given a pointer like that, the model may search again or lose facts that it needed. Results from earlier turns stay exactly as they were sent. If repeats make up only a small share of input tokens, the merge isn't worth doing.

Some workflows chain several calls, such as finding a member, listing loans and checking each due date, and only the overdue titles matter at the end. Programmatic tool calling suits this case, because code makes the calls and the filtered result is all that enters context. Its documentation gives a figure of 24% fewer input tokens on agentic search benchmarks, along with a higher score.